Novel or high-stakes work is what a financial firm should keep out of its Claude pilot. The better candidates are heavy on documents and follow a standard shape. A claims summary, a regulatory filing or a know-your-customer (KYC) file review could fit on the back-office side, while front-office teams might have Claude produce a first draft of a credit memo, pitch book section or research note. Anthropic gives this advice in the Claude adoption roadmap within its guide "Claude for the financial industry."